Admin API keys in Claude for Government, the read-only credentials that scripts use for audit events and usage reports, are limited to 50 active keys per organization. What a key reads makes no difference: keys with **Compliance activity feed**, **Usage and cost reports**, or both all count toward the same 50. Keys that have been revoked don't count toward the limit.